Two queues exist in a solar installer's helpdesk tool: one for settings an admin can change, one for tasks a person signs off by hand. Its maintainer searches the Security posture response of Claude Platform's Compliance API for a "kind" field and finds none, because no field names the kind of control.

Two statuses carry the `failed` rating. `review` belongs to automatic controls and means the current value is looser than the recommended value. `failed` can be automatic or manual: either the value does not meet the recommendation, or an attestation (a person's sign-off) that the response leaves out gives this result. For `failed`, a `null` `current_value` marks a manual control. In Python:

```python
if control["status"] == "review":
    kind = "automatic"
elif control["status"] == "failed":
    kind = "manual" if control["current_value"] is None else "automatic"
```

An automatic `failed` entry may still stem from a hidden attestation rather than from the setting.